**I assumed a top-level `SKILL.md` overrides `plugin.json`, since it's more specific. Both set `version`. Which one ends up in the manifest?**

The `plugin.json` value does. In an upload to the Plugins API (Claude Enterprise organizations only), the manifest file `.claude-plugin/plugin.json` wins wherever both files set a value.

A top-level `SKILL.md` contributes only when its frontmatter declares plugin components under a manifest key, such as `commands` or `mcpServers`. In that case the server merges those keys into the manifest and brings along the frontmatter's `description`, `version`, and `license`. One key is excluded: `hooks` stay with the skill and are not merged. So your `SKILL.md` version is used only if the file declares components and `plugin.json` sets no `version` of its own.